**Q: New to evals here. My ticket classifier runs on the Claude API and scored 88%. Can I just report that number?**

Look at class balance first, which is how the labels are distributed across your cases. Then compute the majority-class baseline: the score you would get by always predicting the most common label. For classification-style evals, report that baseline alongside the model's score.

Suppose, as an illustration, that 85% of your tickets carry the same label. A system that ignores the input and always answers with that label scores 85%, so your 88% is only three points above doing nothing. With a balanced set, the same 88% would read very differently. Showing both numbers lets readers see how much the model adds.